**Spotted `httpx-aiohttp` in our lockfile. Related to the SDK bump?**

*I expected the `anthropic` entry to be the only pin involved in going from 0.x to 1.x of the Python SDK.*

It's related, and it is the other pin to look for next to the `anthropic` entries in manifests and lockfiles. The name has two spellings, so search for both:

```bash
rg -n -F 'httpx-aiohttp' .
rg -n -F 'httpx_aiohttp' .
```

What you do next depends on why it is there. If it is pinned only so that `DefaultAioHttpClient()` works, remove it: in 1.x the aiohttp transport ships inside the SDK, and the `aiohttp` extra installs only `aiohttp`. Regenerate the lockfile afterward with the project's own tool, such as `uv lock` or `poetry lock`.